After an hour of digging with Claude, Mei, an analytics engineer at a museum, understands why her visitor report came out empty. Now she wants to refresh the data, run the failed work again, and set up a warning for next time, without leaving the chat.

With the Dagster+ MCP plugin from the Claude marketplace, she can act on what she found. The plugin supports three kinds of action in a Dagster+ deployment directly from the conversation with Claude: materializing assets, launching or rerunning work, and creating alert policies. Its tools include `launch_asset_run`, `launch_job_run` and `create_or_update_alert_policy`. Because Dagster+ MCP also gives Claude access to run logs and Insights, the investigation and the follow-up steps happen in one place, and Mei bases her actions on the findings.